Supermetrics Ads & Marketing Analytics, a plugin in the Claude marketplace for advertising and marketing data, states a limit on how it acts. Its listing says: "Read-only analysis; changes need your OK." In other words, the plugin's analysis reads data without altering it, and anything that would make a change requires the user's approval.